People in the new Slack channel may find Claude off partway through a Terraform channel replacement for Claude Tag (beta API, Claude Enterprise only). The gap runs from the second apply, which switches the `slack` IDs, to the third, which sets the final value and turns `deletion_protection` back on. It occurs when Claude was on in the old channel and the first apply therefore included `enabled = false` on the `anthropic_beta_claude_tag_slack_channel` resource.